A corporate development lead at a food distributor worries that some of the target's biggest customers could walk away once the target has a new owner. She asks counsel which contracts react to the purchase itself.

The "M&A Diligence — Standard" schema, in the corporate-legal plugin's tabular-review skill in Anthropic's claude-for-legal repository, covers this with the `change_of_control` column. It asks whether an agreement addresses a change of control of the target, what triggers the clause and what happens next, and it sorts the answer into one of six options.

```yaml
- id: change_of_control
  label: "Change of Control"
  type: classify
  options: [silent, consent_required, consent_not_unreasonably_withheld, automatic_termination, notice_only, counterparty_right_to_terminate]
  prompt: "Does the agreement address a change of control of the target? What triggers and what happens?"
```

Rows marked `automatic_termination` or `counterparty_right_to_terminate` speak most directly to her worry. The plugin's output is a draft that an attorney reviews.